Compose passes certain variables from your shell into the self-hosted Claude Managed Agents server, and the server uses their values when it calls models. This matters when you bring the Docker Compose stack back up after a full disk. The variables in question are `ANTHROPIC_BASE_URL`, `ANTHROPIC_API_KEY` and `ANTHROPIC_AUTH_TOKEN`. Remove all three from the terminal before restarting PostgreSQL and the stack by running `unset ANTHROPIC_BASE_URL ANTHROPIC_API_KEY ANTHROPIC_AUTH_TOKEN`.